Dreams, available as a research preview, extended its list of supported models on October 1, 2026. The additions came from three model families: Claude Sonnet 5.5, Claude Fable 5.1, and Claude Opus 5.5. The update concerned model support, and Dreams was still labeled a research preview when these models were added.